**Reasoning lost with no edit in the test**

Something on the request path is rewriting the conversation if Claude Fable 5.2, or another model with preserved thinking, loses a thinking block from history that was resent unchanged. The Claude API compares each block's signature with the conversation as it arrives, so an alteration by a serializer, SDK middleware or proxy counts as an edit. The honest replay in the self-test of the Python probe `drop_block_probe.py` surfaces this: it should return `input_transformations: []`, and a drop there halts further measurement and goes into the report first.